**I've cloned `anthropics/cwc-workshops` for Agent Battle and there are two shell scripts. I'm just playing, so `setup.sh` is mine, right?**

Yes. In Agent Battle, the Claude Managed Agents workshop where Claude plays Minecraft, `setup.sh` is the participant launcher. It covers four things: dependencies, the Minecraft server, the bot and the relay, which is the bot's link to the event server. It also reads the event server URL and world seed from `.env.event` automatically. The `/cwc-setup` command in Claude Code uses the same script and troubleshoots for you. Without Claude Code, run it directly:

```bash
./setup.sh
```

The other script, `host.sh`, belongs to the facilitator.